A developer profiling a Claude API integration can infer a lot from the request-building code, but inference leaves the cache hit rate, the input/output split and thinking-token spend as guesses. If the application has been saving token counts for each call, those guesses can be replaced without sending any paid request. The records in question are the per-request `response.usage` values, and a typical day of them is a firmer basis for ordering cost levers than a code estimate.